An agent that needs to read your code and push commits doesn't need to hold your Git access token to do so. With self-hosted Claude Managed Agents, the token stays outside the sandbox, because the self-hosted server inserts it while relaying Git traffic to the host. The feature that works this way is Git repository support for sessions, which places a clone of your repository in the sandbox when the session begins.